**A scheduling server fails on its first trial run**

Priya has built a server that lets Claude read a clinic's appointment calendar. Before submitting it for listing, she adds it on claude.ai as a custom connector, and an error pops up during sign-in. She wonders whether only she, as a tester, would ever see such a message.

Her future users would see it too. Errors for custom and directory MCP connectors show up inside Claude, both on claude.ai and in the desktop app, at two moments: when someone connects the server and signs in, or later when Claude calls one of its tools during a conversation. Developers usually hit them first while testing the server as a custom connector, and the identical messages reach users once the connector is listed. Each message covers several possible causes on the server's side, so Priya should trace hers before she submits.